**How ultrareview posts a PR comment**

Ultrareview, the research preview cloud review in Claude Code (`/code-review ultra`), doesn't send its pull request comment from your computer. Claude Code passes the review's session ID to the Anthropic API. The API then takes the findings stored for that review and posts them through the GitHub account you've connected to Claude. You need the same claude.ai sign-in that the review itself requires. Posting, which needs v2.1.227 or later and a `github.com` PR, is unavailable on third-party providers and whenever `CLAUDE_CODE_DISABLE_NONESSENTIAL_TRAFFIC` is set.